**Q: Is it correct that the model training default differs between personal Claude accounts and company plans?**

Yes, it differs. Claude's pricing page has a "Model training" row for each plan. On the four individual plans, Free, Pro, Max and Ultra, the entry is "Opt-out". On Team, Enterprise (self-serve) and Enterprise (sales-assisted), the entry is "None by default".

The dividing line runs between individual and organization plans, not between free and paid ones. Moving from Free to Pro, Max or Ultra leaves the entry at "Opt-out", while all three organization plans share the "None by default" entry.